Capturing semantic context and compressing it into a vector takes a powerful neural network, a dependence that embedding models share with generative models. Several choices go into that process: how the model is architected, how data is collected, which loss functions are used, and which optimizer is selected. These are among the components tuned for quality by researchers at Voyage AI, an embeddings provider available to Claude Platform developers.